**Requiring a prompt or removing a Microsoft 365 tool in Claude**

Team and Enterprise organizations have two ways to restrain a Microsoft 365 connector tool. If the goal is for Claude to check with the member at least on first use within a conversation, and for members to lose the option of **Always allow**, the setting is **Always ask**, formerly called **Needs approval**. If no member should have Claude use the tool through this connector at all, the setting is **Blocked**.